Agent, environment, session and events are the four terms on which Claude Managed Agents (beta) is built. The agent is the model, system prompt, tools, MCP servers and skills. The environment configures where sessions run. A session is a running agent instance doing one task, and events are the messages between your application and the agent. In practice you create an agent, set up an environment, start a session and stream the agent's responses.